Delegation decisions, in Claude Academy's AI Fluency Framework, are the part of a project plan that sorts tasks by what would benefit them most: human expertise, AI capabilities, or collaboration between the two. Before executing the project with Claude, the learner pulls up the plan and quickly reviews these decisions. The plan is not fixed, so it can be refined at this point based on what the learner has picked up since writing it.